**Automatic disabling of organization webhook endpoints**

Automatic disabling is the step Anthropic takes against a misbehaving organization webhook endpoint, the URL that receives events about a Claude API organization (beta). Three conditions trigger it:

- The endpoint returns a redirect (`3xx`).
- The URL resolves to a non-public IP address.
- Deliveries keep failing.

While an endpoint is disabled, Anthropic skips its events, and the skipped events are not sent at a later time.